The brief-section-drafter skill in Anthropic's claude-for-legal repository tells Claude to research the forum's local rules and the judge's standing orders for length, formatting, citation and filing requirements. Preferences are not an acceptable basis, and for length the skill rejects relying on "what this judge usually wants" when the rule is checkable. Claude is to cite primary sources, such as the local rule number or standing order section, in the drafting notes, and to verify that they are current, because local rules change.